When creating a Message Batch fails in the Claude API's beta `POST /v1/messages/batches` call, the failure may be a general HTTP error or may carry one of six specific codes. A 429 can be `enforced_spend_limit_reached` and a 403 can be `linked_billing_required`. A 400 can be `organization_on_hold`, `cmek_key_disabled`, `workspace_human_review_disabled` or `claude_code_key_creator_not_member`. To find which of these codes applies, read the response body's `error.details.error_code` value.